**Questions and answers: tracing Claude cost to sessions, channels and tags**

All answers concern `GET /v1/organizations/analytics/cost` on the Claude API. The endpoint is in beta (`anthropic-beta: analytics-usage-cost-2026-08-24`), takes a `read:analytics` key or an Admin API key, and is closed to organizations with HIPAA readiness enabled.

**How do I see what one Claude Managed Agents session cost?**
Put its tagged ID, of the form `sesn_...`, in `session_ids[]`. Up to 100 sessions fit in a request, and `group_by[]=session_id` gives each its own row.

**Can I find which Slack channels generate spend?**
Send `group_by[]=slack_channel_id` for a per-channel breakdown. `slack_channel_ids[]`, also limited to 100 items, restricts the report to usage that originated in the channels you name.

**I sent `order_by=time` for a session and the rows are still ranked by spend. Why?**
Time ordering needs buckets. Until `time_bucket_width` is set, `time` is treated the same as `amount`. Add a width such as `1h`, along with the `ending_at` it requires. Buckets then follow the `order` direction, newest first by default, and rows sharing a bucket are listed by `amount` from highest to lowest.

**How do several `tags` values interact?**
The `tags` filter selects usage by tag value. Alternatives under a single key are OR'ed, while separate keys must all match:

```
tags[claude_project][cost_code][]=CC4410
tags[claude_project][cost_code][]=
```

This pair matches usage whose claude.ai Project carries `CC4410` and also usage with no `cost_code` value, since an empty value stands for an absent one. Twenty values in total, across every key, is the maximum. The filter returns a 400 for a parent organization's key or where the organization can't use these tags, and its contents can appear in request logs.